**I tried `claude plugin eval` and got "plugin eval is currently in early access". Do I have to sign up for something?**

The message is about your Claude Code build. The version you're running predates general availability of the command, so the remedy is an upgrade:

```bash
claude update
```

After it finishes, start a fresh session and run `claude plugin eval` again. Plugin evals require Claude Code v2.1.269 or later, and `claude --version` shows which version you have.

A similar-looking message, "plugin eval is currently unavailable", has a different cause. That one means Anthropic has switched the command off on the server side, not that your build is too old.